# SDK phrasebook: naming a workspace and a region for Claude Platform on AWS

A Claude Platform on AWS client (in beta across the SDKs) needs to know which workspace its requests target and, in most setups, which AWS region to use. Each language spells these two settings in its own way.

| SDK language | Workspace setting | Region setting |
| --- | --- | --- |
| Python | `workspace_id` | `aws_region` |
| TypeScript | `workspaceId` | `awsRegion` |
| PHP | `workspaceId` | `awsRegion` |
| Go | `WorkspaceID` | `AWSRegion` |
| Java | `.workspaceId()` | `.region()` |
| C# | `AwsClientOptions.WorkspaceId` | `AwsClientOptions.AwsRegion` |
| Rust | `.workspace_id()` | `.region()` |

Both settings are supplied when the client is created, and each one overrides an environment variable. The workspace setting wins over `ANTHROPIC_AWS_WORKSPACE_ID`, and the region setting wins over `AWS_REGION`. You can pass one, both or neither.

Passing neither is valid when the environment holds the values. In Python, the shortest form takes no arguments:

```python
from anthropic import AnthropicAWS

client = AnthropicAWS()
```

The longer form fixes one value in code and leaves the other to the environment:

```python
client = AnthropicAWS(aws_region="us-west-2")
```

Here the region is `us-west-2` whatever `AWS_REGION` says, while the workspace ID still comes from `ANTHROPIC_AWS_WORKSPACE_ID`.

Neither value is guessed for you. A client that finds no workspace ID fails with an error. A client that needs a region and finds none fails in the same way. When translating a service between languages, watch the capitalization: Go writes `WorkspaceID`, while C# writes `WorkspaceId`.